A freight marketplace reads carriers' emails and records each quote through a `save_quote` tool that its developer defined. To make sure Claude calls it, the code sets `tool_choice` to type `tool`. On switching to Claude Opus 5.5 (`claude-opus-5-5`) the calls fail, and trying type `any` as a workaround fails in the same way.

At its release on September 22, 2026, Claude Opus 5.5 returned a 400 error for both `tool_choice` types, `any` and `tool`. Claude Fable 5.1 behaves the same way, so switching to that model is no escape.

The replacement has two parts. First, set the choice to `auto`:

```json
"tool_choice": {"type": "auto"}
```

Second, use strict tool use, the feature that guarantees tool inputs conform to the tool's schema, so that the quotes passed to `save_quote` have the shape that the marketplace expects.